"Make me a nice landing page," types a hurried founder, without saying what the company sells. She expects colors and fonts to come back at once.

Under the frontend-design skill from anthropics/claude-plugins-official, Claude is told to settle the subject first. When a brief doesn't identify the product or subject matter, Claude should identify it before designing and confirm with the client. Its proposal can name one concrete subject, the design's audience and the design's primary job. Anything in its memory about the client's preferences, or about what she is building, serves as a hint.

The reason is that the skill locates distinctive visual choices in the subject's industry, subject matter, materials and vernacular. Its own example: a design for a toy for girls aged 8–11 will look very different from a dashboard for financial analysts.